**Where should a payment tool get its payee?**

The payee should come from the application's records. Passing along whatever Claude wrote in the tool call is the thing to avoid, and that applies equally to addresses and URLs. A payment tool can take an ID and resolve it, as in this Python sketch with the application's own names:

```python
def find_payee(payee_id, payees):
    return payees.get(payee_id)  # None if the ID isn't on record
```

Checking the value against a list that the application keeps also works. Both approaches are recommended for risky steps with async tools on the Claude Messages API.